**"Sync from GitHub"**

"Sync from GitHub" connects a repository as a plugin marketplace for a Claude Team or Enterprise organization. With Cowork and Skills both enabled, open Organization settings > Plugins & skills, click the "Marketplaces" tab, click "Add plugins," and select it. Enter the repository in owner/repo format:

```
acme-corp/claude-plugins
```

Your personal GitHub token is verified to confirm that you have access, and Cowork then uses its GitHub App installation token for sync operations. If the repo isn't visible, check that the Claude GitHub App is installed in it.